Samir, a systems administrator, schedules an agent to refresh a README overnight. Nobody watches the terminal at that hour, and he only wants to look through what happened once the job is over.

The Claude Agent SDK does not require printing messages as they arrive. When live output is not needed, a script can collect the messages inside the `query` loop and read them after the loop ends, which happens when Claude finishes the task or hits an error. `query` is the SDK's entry point and yields one message per iteration. In the Python SDK, Samir appends each message to a list:

```python
import asyncio
from claude_agent_sdk import query, ClaudeAgentOptions, ResultMessage


async def main():
    messages = []
    async for message in query(
        prompt="Create a README.md documenting the functions in utils.py",
        options=ClaudeAgentOptions(
            allowed_tools=["Read", "Glob"], permission_mode="acceptEdits"
        ),
    ):
        messages.append(message)

    for message in messages:
        if isinstance(message, ResultMessage):
            print(f"Done: {message.subtype}")


asyncio.run(main())
```